**Q: Foundry + Claude + MCP: which API surface, which models, which header?**

On Microsoft Foundry, the MCP connector is listed for the Messages API only. Its status is beta, and it covers all models. The required beta header is `mcp-client-2026-11-21` or `mcp-client-2025-11-20`; `mcp-client-2026-09-15` is not listed for Foundry.

Managed Agents has no MCP connector listing on Microsoft Foundry, unlike the Claude API, Claude Platform on AWS, and Claude Models on Google Cloud (Anthropic managed), which list both APIs. Connecting Claude to a remote Model Context Protocol server on Foundry therefore follows the Messages API pattern: pass `mcp_servers` and a matching `mcp_toolset` in `tools` on each request, and for OAuth servers supply your own token as `authorization_token`.